A prompt too short to be cached with a block-level `cache_control` marker stays too short after the marker is replaced by a top-level field, because the minimum token threshold does not move. Write and read prices, the `tools`, `system`, `messages` ordering of the prefix and the lookback limit of 20 blocks carry over unchanged as well. The reason is that automatic caching in the Claude Messages API uses the infrastructure that explicit cache breakpoints use.